**The Claude in Chrome side panel as a Claude Cowork session**

Anthropic announced in its product changelog that the side panel of Claude in Chrome is now a Claude Cowork session. A user who opens the side panel is working in a Cowork session from that moment. Anthropic described three consequences of the change, and each one ties work in the browser to the rest of the user's work with Claude.

The first concerns the record. Browser conversations are saved to the user's history, and what a user does in the Claude in Chrome side panel lands there.

The second concerns what the user has at hand. The user's skills and connectors come along into the browser, so a conversation held in the side panel can use them.

The third concerns where work ends. A task that begins in a browser tab can be finished later in the Claude desktop app, the Claude web app, or the Claude mobile app. Anthropic illustrated the announcement with an image of the Chrome side panel and the desktop app showing the same invoice summary.

Anthropic's own one-line summary of the change lists the three points together: "Browser conversations are saved to your history, use your skills and connectors, and continue in the Claude apps."